How many accounts were named on a Claude artifact's allowlists is recorded in the Compliance API feed (GET `/v1/compliance/activities`), but each number means something only when the corresponding sharing mode is `users`. With `new_mode` set to `org`, for instance, the after-change read count is not meaningful. The `claude_artifact_sharing_updated` activity holds the write allowlist sizes in `previous_write_user_count` and `new_write_user_count`, and the read allowlist sizes in `previous_user_count` and `new_user_count`.